**Worked example: a bug fix in anthropic-sdk-rust, from test to changelog entry**

Suppose a contributor fixes hand-written code so that a socket closes on timeout. The `CLAUDE.md` of anthropics/anthropic-sdk-rust shapes the work as follows.

**The test.** A behavior change needs a test that fails before the change and passes after it. The test goes in a hand-written file, because the generated tests for API methods only check shapes against the mock server. It exercises the public API with HTTP mocked and covers both sides of any guard. Had the code shaped a request, the test would assert on the wire request: method, path, headers and body.

**The fixtures.** Test data is built from what the server sends, with obviously fake keys and IDs. In a stream fixture, a key that the server omits is left out, not set to `null`. Cases that differ only in input share one parameterized test, and a test that changes an environment variable or other process state puts it back.

**The claims.** Before writing "the API rejects X" in a comment, error message or PR, the contributor checks the official API docs. A bug report or third-party page doesn't count.

**The entry.** If `.version-manifest.json` exists, CI fails a PR that has neither a changelog entry nor the `skip-changelog` label. The contributor adds a file such as `.changelog/close-socket.md`:

```
fix(client): close the socket on timeout
```

Migration notes, if needed, follow a blank line as Markdown. A footer there does nothing, and only a `!` marks an entry as breaking. Release automation later moves the entry into `CHANGELOG.md`, which is not hand-edited.

**The type.** An entry uses `feat`, `fix`, `perf`, `revert`, `chore`, `docs`, `style`, `refactor` or `build`. The hidden types `test` and `ci` fail CI, with or without a `!`. A change that users will notice gets a changelog note, even when it fixes a bug.